**Recipe: a read-only inventory of skills and versions on Claude Platform**

Goal: produce a weekly report of a team's skills and their versions without changing anything. The Skills API has four read operations, every one of them a `GET`, and the report can be built from those alone.

The report is shaped like the API. Skills form the outer level, at `/v1/skills` and `/v1/skills/{id}`. Versions form the inner level, nested under each skill at `/v1/skills/{id}/versions` and `/v1/skills/{id}/versions/{version}`. The job is therefore one loop inside another.

1. Call List Skills, `GET /v1/skills`, to start the outer loop.
2. For each skill, call Get Skill, `GET /v1/skills/{id}`, to fetch that skill by its ID. The same path with `DELETE` is Delete Skill, so fix the method to `GET` in the report's HTTP helper.
3. Call List Versions, `GET /v1/skills/{id}/versions`, to learn which versions the skill has.
4. When the report needs one version in particular, call Get Version, `GET /v1/skills/{id}/versions/{version}`.

A useful final column compares the version lists with the team's Managed Agents agent definitions. An agent attaches a skill through a skill reference, an entry in its `skills` array. The reference has an optional `version` field that holds either a specific version number or `"latest"`. For a reference with a specific number, check that the number appears in the output of step 3. For a reference with no `version` field, print `"latest"`, because that is the default.